The Binder Gauntlet guide, which accompanies Anthropic's Claude Code skill for de novo miniprotein binder design, is addressed to protein engineers, computational biologists and structural biologists in discovery groups. It assumes they already know what a binder campaign involves, and it does not teach protein design. Readers should be able to read a protein structure and interpret the scores that structure-prediction programs report: ipTM, pLDDT and interface predicted-aligned-error. They also need to judge the result themselves, "because a confident prediction does not prove that a design binds."